**Plugins and Customize > Plugins after migration**

**Plugins**, or **Customize > Plugins** depending on what the sidebar shows, is where Claude Desktop users install the plugins they want after migrating from a cloud provider to Claude Enterprise. Related setup is also left to each user. Remote connectors have to be set up again, as do any plugin marketplaces that are missing, and plugins and extensions need whatever keys or sign-ins they require.